Which string should a Java dispatcher expect when Claude calls a class-based tool? In the Anthropic Java SDK's beta tool API there are two cases. With no naming annotation, the expected string is the class's simple name in lowercase snake case, so `GetWeather` arrives from `toolUseBlock.name()` as `get_weather`. When the class declares its own name, that text is used unaltered, with no case conversion. The annotation that declares it is `@JsonTypeName`:

```java
@JsonTypeName("lookupWeather") // Claude's tool calls carry "lookupWeather"
static class GetWeather {
    public String location;
}
```